A language tutor uses a flashcard deck built as an MCP App. During a lesson, she has Claude add twenty vocabulary cards, and they appear on screen. Later the deck loads again and the new cards are gone. Priya, the developer, had kept them in a variable in the page's script.

The cause is how Claude reloads a view, meaning one rendered instance of an MCP App's UI. When a view loads again, it starts from the app's HTML. Changes that lived only in the view, including those made by app tools (tools registered in the view so that Claude can change the display), aren't part of that HTML.

Priya should store anything that needs to be kept on her MCP server. A view can call its own server's tools with `app.callServerTool`, and the user sees no approval prompt for those calls.